**Q: Command and flags for the product-legal cold-start interview?**

The setup interview for the `product-legal` plugin in anthropics/claude-for-legal starts with:

```
/product-legal:cold-start-interview
```

The skill's argument hint lists two flags. `--redo` re-interviews you, which you need when the config is already populated, because the skill otherwise skips the interview in that state. `--check-integrations` only re-probes your connectors and asks no interview questions:

```
/product-legal:cold-start-interview --check-integrations
```

Pick `--redo` to go through the questions again, and `--check-integrations` if only your connected tools have changed.